User OAuth and Device Flow apps on Zoom request their scopes during authorization, in the authorization URL. The partner-built Zoom plugin's OAuth skill shows a space-separated `scope` parameter set next to `response_type`, `client_id` and `redirect_uri`:

```javascript
const authURL = new URL('https://zoom.us/oauth/authorize');
authURL.searchParams.set('response_type', 'code');
authURL.searchParams.set('client_id', CLIENT_ID);
authURL.searchParams.set('redirect_uri', REDIRECT_URI);

// Request specific scopes (space-separated)
authURL.searchParams.set('scope', 'meeting:read user:read recording:read');
```

The user then sees a consent screen that lists these permissions, with Deny and Authorize buttons.